Nothing moves downstream until analysts have reviewed, iterated on, and approved the agent's outputs, says Anthropic's guide for the financial industry, and the guide applies this to both ways of running an agent. A firm can go through Claude Managed Agents in the Claude Platform, where Anthropic hosts the agent as a cloud service. For desktop use with a human in the loop, it can instead install a plugin in Claude Cowork and the Microsoft 365 add-ins. Both options are open to every role among Anthropic's ten pre-built finance agent reference architectures.